**Attending Code with Claude 2026: in person or remotely**

Anthropic's March 18, 2026 announcement of Code with Claude, its full-day conference for developers and founders, described two ways to take part. A person could apply for an in-person seat or register for the livestream. The two routes had different conditions.

| | In person | Remote |
|---|---|---|
| Action | Apply for a seat | Register for the livestream |
| Availability | Limited in all three cities | Available to all |
| Selection | Random drawing | Open to all |
| Timing | Applications opened March 18, 2026, with notification in early April | Watch live, or use the session recordings |

An application did not guarantee a seat. Because space was limited in San Francisco, London and Tokyo alike, Anthropic said that attendees would be chosen by random drawing and that applicants would hear back in early April. Anthropic said that both livestream access and recordings of sessions would be available to all, so an applicant who was not drawn could still watch.

Anyone applying for a seat also had the dates to consider. Anthropic set the San Francisco event for May 6, 2026, the London event for May 19, 2026, and the Tokyo event for June 10, 2026. The day's format, as Anthropic described it, consisted of live workshops, demos of the latest capabilities, and 1:1 office hours with the teams behind Claude.